A developer running a recipe-suggestion chat on the Claude API keeps hearing that it "feels slow", yet the dashboard shows one average response time per request and offers no clue about the cause.

Latency on the Claude API is best judged per completed task, on the wait that the cooks using the app actually feel. Four measures locate that wait. Time to first token is how long until the response starts, even if it starts with thinking. Time to first visible output is how long until the first text or the start of a tool call. Time to finish is how long until the response is complete. Output speed is tokens per second between the first token and the last.

The developer should define the task, such as one finished recipe suggestion, and record all four measures for it in place of the single average.